# User FAQ: sign-ins and approvals for plugin connectors in Claude Desktop on 3P

These answers concern remote MCP servers that plugins bring to Claude Desktop on 3P, which the app shows under **Connectors** on each plugin's page.

**How do I sign in for Code?**
Have a local Code session running that loads the plugin, because **Connect** is available only then. Go to **Plugins**, select the plugin, find the server's row, and click **Connect**. The result covers local Code sessions.

**How do I sign out of a server I connected outside Code?**
Open the server's page under **Plugins** and click **Disconnect**. The sign-in is removed from your device. Claude Desktop also revokes it at the authorization server when that server supports revocation.

**Is my sign-in encrypted on disk?**
Not on Windows or Linux. There, sign-ins to plugin servers sit in an unencrypted file.

**What does Allow for all tasks do?**
In the Claude tab, it lets Claude use a remote server's tool without asking in later sessions and conversations that are in **Manual**. You can click it for a tool in any plugin, even one your organization didn't supply, unless your administrator's settings remove the option. In **Auto**, the safety classifier goes on reviewing every call.

**How far does that approval reach?**
It is saved on the device where you gave it, and it is specific to that tool of that plugin's server at that address.

**Can I take it back?**
Yes. Remove it under **Plugins**, on the plugin's page.